Dropping the tool definitions, or swapping in a different system prompt, may look harmless for a call that only asks Claude for a summary. It breaks a requirement, though: that call has to carry the same system prompt and tools as the conversation it condenses. For Claude models with preserved thinking there is a concrete cost, since turns retained after the summary lose the validity of their thinking when the two differ. The call in question is the on-demand compaction request, made with `"compaction": {"type": "summarize"}` under the Claude API beta header `compact-2026-09-04`.